**How to start a Claude Managed Agents session in Python**

These steps use the beta surface of the Anthropic Python SDK. `MODEL` holds your model ID.

**1. Create the agent.** Pass a name, model, system prompt and tools; a `metadata` dict is optional. The built-in agent toolset and your custom tools share one `tools` list.

```python
from anthropic import Anthropic
client = Anthropic()

agent = client.beta.agents.create(
    name="notes-agent",
    model=MODEL,
    system="Use find_notes to fetch notes before answering.",
    tools=[
        {"type": "agent_toolset_20260401",
         "default_config": {"enabled": True,
                            "permission_policy": {"type": "always_allow"}}},
        {"type": "custom",
         "name": "find_notes",
         "description": "Return stored notes, optionally filtered by tag.",
         "input_schema": {"type": "object",
                          "properties": {"tag": {"type": "string"}},
                          "required": []}},
    ],
)
```

**2. Create an environment, then the session.** The session refers to the environment by ID and to the agent by ID and version.

```python
env = client.beta.environments.create(
    name="notes-env",
    config={"type": "cloud", "networking": {"type": "limited"}},
)
session = client.beta.sessions.create(
    environment_id=env.id,
    agent={"type": "agent", "id": agent.id, "version": agent.version},
    title="Notes demo",
)
```

**3. Open the stream and send the question inside it.** The `user.message` event goes out within the `with` block, and you then iterate over `stream` to read what happens.

```python
question = "List every note tagged 'todo'."
with client.beta.sessions.events.stream(session.id) as stream:
    client.beta.sessions.events.send(
        session_id=session.id,
        events=[{"type": "user.message",
                 "content": [{"type": "text", "text": question}]}],
    )
    for ev in stream:
        print(ev.type)
        if ev.type == "session.status_idle" and ev.stop_reason:
            break
```

This minimal loop only prints event types and stops at the first idle status that carries a stop reason. A real loop also answers `find_notes` calls, because your application executes custom tools and the session pauses with `requires_action` until it does.